**Question batch size in the litigation-legal cold-start-interview skill**

The cold-start-interview skill, which sets up the litigation-legal plugin in anthropics/claude-for-legal, caps each of Claude's turns at 2-3 answerable prompts. Subparts count toward that cap, so a single question with 5 subparts is treated as 5 questions. The skill gives a practical test: can the user answer without scrolling? If the questions do not fit on one screen, there are too many. Where possible, it prefers structured tap-through questions, which require neither scrolling nor typing.